**The SDK scrubs filesystem paths before anything goes to the model, right? That's why I haven't bothered in my browser driver.**

No, that cleanup is your job. The browser toolset class, in beta in Anthropic's Python and TypeScript SDKs, leaves local paths visible in four kinds of text that your driver writes: the error text of a member (an action method you implement), the line that an action like `left_click` returns, the error on a failed download, and the message of a dismissed dialog. The checks you configure are no different. When your URL policy, file policy or `confirm` approval callable raises `ToolError`, Claude gets the message word for word, so write those messages without local paths in them.